`priv: flag` and `priv: review` are two of the three privilege states that the `/chronology` skill in Anthropic's litigation-legal plugin (repository anthropics/claude-for-legal) assigns to timeline entries under the B-mixed posture, where documents are mixed or not yet screened. `priv: flag` marks material that is confidently or likely privileged: communications with counsel, work-product memos, privileged drafts and joint-defense material. It is also the default for anything uncertain, such as a close dominant-purpose call, borderline litigation contemplation or mixed content. `priv: review` marks documents where the call couldn't be made at all, for example unreadable ones or those lacking sender/recipient metadata.